Neither the Word draft nor the photo-heavy 6 MB appendix shows up on screen when a nonprofit's developer reviews eval results for a grant-writing assistant built on the Claude API. Both appear only as things to download, and she wonders whether the paths are wrong.

This is how the full `/claude-api hillclimb` report behaves, and each file hits a different rule. Attachments of a kind the viewer doesn't render, namely `file` (docx, pptx and similar), show as a download chip:

```json
"attachments": [{"kind":"file","ref":"v2/out/proposal.docx"}]
```

The appendix is caught by size. Only files under roughly 2 MB are inlined into `report.html`, and larger ones stay as download links so the report doesn't balloon. Under that limit, the viewer renders `image`, `svg`, `html`, `pdf`, `json` and `text` attachments in place. The lite report renders no artifacts of any kind or size.